Customers of a moving company's quote page should see the estimate in large type, with the reasoning tucked into a fold-out below. The PHP code grabs `$message->content[0]->text` from a Claude Opus 5.6 reply and throws an error.

When a response includes thinking, the Anthropic PHP SDK returns one or more `ThinkingBlock` objects ahead of the `TextBlock` in `$message->content`. The first element is therefore not the answer. Loop over the blocks and sort them by kind:

```php
use Anthropic\Messages\ThinkingBlock;

$reasoning = '';
$estimate = '';
foreach ($message->content as $block) {
    if ($block instanceof ThinkingBlock) {
        $reasoning .= $block->thinking;
    } elseif ($block->type === 'text') {
        $estimate .= $block->text;
    }
}
```

Reasoning is read from `$block->thinking` and the answer from `$block->text`. On Opus 5.6 the thinking text is empty by default, so the fold-out also needs `thinking: ['type' => 'adaptive', 'display' => 'summarized']` in the request.